**Should every `anthropic_beta_memory` resource get `ignore_changes`, or just some?**

Add it to the documents that agents own. Agents edit memory documents during sessions, so a configuration that also manages a document's content can overwrite those edits. In the Anthropic Terraform provider, each document has an `anthropic_beta_memory` resource, and the setting goes there:

```hcl
resource "anthropic_beta_memory" "notes" {
  # other arguments go here

  lifecycle {
    ignore_changes = [content]
  }
}
```

Decide per document by asking who maintains its text. If an agent is expected to update it while working, add the block, so that Terraform stops treating changes to `content` as something to reverse.